**When can a Stable MCP extension's behavior change, and who signs off?**

Implementers get predictable change points: a Stable extension changes only through a new revision, published at the same time as, or later than, a new core protocol revision being released as Current. No Core Maintainer review is involved, since approval from the extension's own repository maintainers (Extension Maintainer approval) is enough. To preview what is coming, an implementer reads the place where proposals accumulate until then, which SEP-3392 (Extension Lifecycle, created 2026-09-25) names as the extension's `draft/` directory in the Model Context Protocol extension repository.